Ten or twenty seconds without a result after submitting an AWS KMS key on Claude Enterprise is within the expected range, as the check may need up to 30 seconds. An unsuccessful attempt calls for finding the cause and trying again, and it's reported as **The encryption key couldn't be added.** A successful one permanently adds the customer-managed encryption key (CMEK) to the organization. You'll recognize it by the words **Encryption key configured.**, and at that point you click **Done**.